**We buy both API credits in the Console and extra usage on our subscription. Can the compliance log tell those purchases apart, or do they all look the same?**

Both show up under one activity type, `platform_prepaid_credits_purchased`, in the Claude API compliance feed (`GET /v1/compliance/activities`), but the `purchase_path` field separates them. A value of `api_credits` means API Console prepaid credits were bought. A value of `usage_credits` means extra usage credits on a subscription plan. The field also lists a third value, `unspecified`, so code that groups purchases by kind should handle it too. For totals per kind, group on `purchase_path` together with `currency`, then add up `amount_minor_units`.